An upload sent as `application/octet-stream` is what the Anthropic TypeScript SDK produces when the value handed to `client.files.upload()` has no content type, and a stream is the typical example. Directly passed `File` and `Response` objects behave differently: the SDK keeps the type they already have. When a specific content type is wanted, declare it through the `type` field, either in the `File` constructor or in the options of the SDK's `toFile()` helper.

```typescript
import fs from "node:fs";
import Anthropic, { toFile } from "@anthropic-ai/sdk";

const client = new Anthropic();

await client.files.upload({
  file: await toFile(fs.createReadStream("/path/to/file"), undefined, {
    type: "application/json"
  })
});
```